**I thought the text editor tool was an Opus/Sonnet/Haiku thing. Does it work on Claude's Fable or Mythos models at all?**

It does, and seven models across those two families support it. On the Fable side, the supported IDs are `claude-fable-5-2`, `claude-fable-5-1` and `claude-fable-5`. On the Mythos side, they are `claude-mythos-5-2`, `claude-mythos-5-1`, `claude-mythos-5` and `claude-mythos-preview`.

To use the tool with one of them, set that ID as the `model` in your Messages API request and include the text editor tool, named `str_replace_based_edit_tool`, in `tools`. The tool lets Claude view, create and edit text files through commands that your own application carries out.